**Q: I've pinned the endpoints and parameters for signing in with Claude in our integration tests. I assume those are frozen now that the feature is public?**

They aren't frozen. Signing in with Claude is a Beta Service, which means it is prerelease software, and its endpoints, parameters and behavior can all change while the beta lasts. Anthropic also cautions that it might not be suitable for production use, so weigh that before you make it a path that real users depend on. The service is provided under your agreement with Anthropic, such as the Commercial Terms of Service (https://www.anthropic.com/legal/commercial-terms), together with the Service Specific Terms (https://www.anthropic.com/legal/service-specific-terms). If one of your pinned tests starts failing during the beta, a change on Anthropic's side is a possible cause.